**Letting Claude Desktop work with files, tools, apps and hardware**

Editing code and running Git operations directly on the filesystem, integrating with a locally installed Docker, IDE or database, controlling a desktop application through its local API, and integrating hardware for a specialized workflow all depend on access to the user's machine. Claude Desktop gets that access from a Model Context Protocol (MCP) server running locally, installed as a desktop extension.